`computer_20250124` serves five models as a beta version of Claude's computer use tool, which provides screenshot, mouse and keyboard control of a desktop: Claude Haiku 4.5, Claude Sonnet 4.5, Claude Sonnet 4, Claude Opus 4.1 and Claude Opus 4. Four of them, every one except Claude Haiku 4.5, are retired on Anthropic-operated platforms, while partner-operated platforms set their own schedules. Requests need the `computer-use-2025-01-24` beta header.